A beekeeping cooperative's developer writes a script that copies his Claude Platform setup into a spreadsheet. He expects to capture the login tokens that his hive-reporting agent uses and the authorization header sent to his monitoring collector, but no API response contains either value.

Both are write-only by design. Vault credential values in Claude Managed Agents (beta), such as OAuth tokens and client secrets, are never returned in API responses. The same holds for the request header values of an OpenTelemetry destination.

These two secrets share a second property that matters because the cooperative uses customer-managed encryption keys (CMEK): Anthropic's key encrypts them, and the cooperative's key does not. His spreadsheet should label both rows as under Anthropic's key, and his script should stop trying to read the values back.